The workspace with 30-day retention receives requests for customers ("end customers") who aren't eligible for zero data retention (ZDR), on the Claude models covered by a company's Platform Zero Data Retention terms. Eligible end customers' requests go through a separate workspace that has ZDR. The 30-day workspace also takes part of some eligible end customers' traffic. When an eligible end customer serves Claude to its own customers, only its internal use can get ZDR, so the rest of its requests go through the workspace with 30-day retention.